The founder of a board-game rules assistant plans to have publishers pay for their own Claude usage. She intends to write the integration once, freeze it, and move her only engineer to other work.

That plan assumes more stability than the platform offers at this stage. Linked billing, which bills customers' Claude organizations for usage in a product, runs through an OAuth app, and Claude Platform OAuth is a Beta Service. That means prerelease software, provided under the agreement with Anthropic, such as the Commercial Terms of Service, together with the Service Specific Terms.

During the beta, endpoints, parameters, and behavior can all change, and the service might not be suitable for production use. The founder should read those terms and reserve engineering time to adjust the integration if something changes.